A paralegal nearly missed a subsidiary's annual report last spring. He now wants one view of what comes due over the next three months across the whole group.

The corporate-legal plugin in Anthropic's claude-for-legal repository has a command for this:

```
/corporate-legal:entity-compliance
```

It initializes a compliance calendar from the entity list, surfaces annual-report and registered-agent deadlines, and shows the filings due in the next 30, 60 or 90 days across subsidiaries.

The calendar depends on information gathered earlier. The entity list comes from the Entity Management module of the plugin's cold-start interview, the setup conversation that writes the practice profile. There the paralegal uploads an org chart or entity list, or answers questions that produce a starter entity table. If that module was never set up, `/corporate-legal:cold-start-interview --module entities` adds it. As with every output of the plugin, the tracker is a draft for attorney review.